# Troubleshooting connections to a Streamable HTTP MCP server

These entries cover MCP servers written with the MCP Python SDK and started with `mcp.run(transport="streamable-http")`.

**`claude mcp list` reports "MCP endpoint not found".**

```plaintext
rooms-http: http://localhost:8000 (HTTP) - ✘ Failed to connect — MCP endpoint not found at http://localhost:8000. Check the URL in your MCP config.
```

The URL lacks its path. The SDK serves at `/mcp` on port 8000 by default, so the complete local address is `http://localhost:8000/mcp`. With the right URL, the same Claude Code command shows "✔ Connected".

**Claude Code connects to localhost, but the Claude app can't.** The name localhost means 127.0.0.1, your own computer, and only programs running there can reach it. Claude Code is such a program. The Claude app connects from Anthropic's cloud, so the server must be hosted at a public HTTPS URL.

**The URL entered in the Claude app includes `:8000`.** Remove the port and keep the path, for example `https://rooms.example.com/mcp`. The Claude app uses only the standard HTTPS port, a restriction that Claude Code doesn't have.

**The hosted server can't be reached over the network.** Check that `mcp.run()` receives `host="0.0.0.0"`. That argument opens the server to network requests; when it is absent, access is limited to programs on the same computer.

**The server refuses requests.** The SDK rejects requests addressed to a name missing from `allowed_hosts`, the hostname list in `TransportSecuritySettings`. Enter the public hostname with and without `:*` (the ending that matches any port), as in `["rooms.example.com", "rooms.example.com:*"]`. When hosting-ready code runs on your own computer, add `"localhost:*"` as well, and omit `host="0.0.0.0"` to keep others on your network out. This list doesn't control who may call the tools; sign-in does.